Pulling text out of a PDF contract before summarizing it with Claude is handled by a different library in each language that Anthropic's legal summarization examples cover. Rust code uses `pdf-extract`, Ruby uses `pdf-reader`, and PHP uses `smalot/pdfparser`. Java relies on `org.apache.pdfbox:pdfbox`, while Go imports `github.com/ledongthuc/pdf`. For C# the choice is `PdfPig`, for TypeScript it is `pdf-parse`, and for Python it is `pypdf`.